**Our Claude Managed Agents job runs overnight with no one at the keyboard. I was going to have my Rust approval function return `true` for every paused tool call so nothing blocks. Fine?**

Don't do that. When nobody is watching a Managed Agents run, deny the tool calls that pause for approval, and never allow every paused call. In the Rust SDK's beta event-streaming loop, the approval function is your own code, taking the tool's name and its input as a `serde_json::Value`. An unattended version returns `false`:

```rust
fn approve(_name: &str, _input: &serde_json::Value) -> bool {
    false // nobody is watching: deny
}
```

Your loop still answers the pause. It maps `false` to the `Deny` variant of `BetaManagedAgentsUserToolConfirmationResult` and sends that with `BetaManagedAgentsEventParams::user_tool_confirmation`.